**Versioning of custom skills**

Versioning is supported for custom skills, the expertise packages that developers create and upload to teach Claude their organization's workflows. The Claude Cookbook notebook "Building custom Skills for Claude" (October 15, 2025) gives it two purposes: it maintains a history of the changes made to a skill, and it makes rollback possible. In that notebook a skill's current version is shown as `latest_version_id`, and message requests select a version through the `version` field of each skill entry, set there to `"latest"`.